Each user of Claude Desktop on a third-party (3P) deployment has a disk for Claude's working files, 10 GB in size when no value is configured. An administrator can choose any whole number from 10 to 100 GB, but a smaller number entered later will not shrink the disk. The setting, labeled "Workspace VM disk size" and supported since 19.9903.0, is the integer key `workspaceVmDiskSizeGB`. Versions earlier than 19.28495.0 know it as `coworkVmDiskSizeGB`, and later versions accept either name.